**Decision guide: send every tool definition, or let Claude search for tools?**

A Claude application can hand over all its tool definitions upfront, or it can use semantic tool search, in which one `tool_search` tool returns relevant tools on demand. The Claude Cookbook recipe "Tool search with embeddings" (Python, model `claude-sonnet-5-5`) teaches the second option. These questions help you choose.

*How many tools do you have?* The recipe draws a rough line at about 100 tools, beyond which upfront definitions become impractical. The strain it describes is context window consumption, higher latency, higher costs and more difficulty for Claude in finding the right tool.

*Is context your tight resource?* Swapping the full set of definitions for the single search tool cuts context usage by 90% or more, according to the recipe, and opens the way to thousands of tools. Teams that manage large tool ecosystems, where context efficiency is critical, run this pattern in production.

*Does it suit your kind of tool?* The pattern is meant for domain-specific libraries. Internal APIs, database operations, internal systems and third-party integrations all qualify.

*Is the small demo a sign of a limit?* It is not. The recipe works with only 8 tools, split between Weather and Finance, purely to keep the demonstration clear. The semantic search approach carries over without modification to libraries that hold hundreds or thousands of tools.

*Can your team follow it?* The recipe expects Python fundamentals, namely functions, dictionaries and basic data structures, along with a basic understanding of Claude tool use.